A reference design, as Anthropic's December 12, 2025 article on Diode Computers explains, is something electrical engineers build when they want to use a certain chip. Building one is an important task: the designer relies on hundreds of pages of documentation to understand what components the chip needs to be operational. A typical chip might require up to a dozen ancillary parts, such as resistors, capacitors and inductors, and well-structured information on how to wire them up can be sparse.